**Compaction returned 200 but `content` is empty**

*I treat any 200 from the compaction call as success. Today one came back with nothing in `content` and my code crashed. Shouldn't a failed summary be an HTTP error?*

It isn't one. If on-demand compaction (Claude API beta `compact-2026-09-04`) can't produce a summary, the status remains 200. The `content` is empty, no `compaction` block is present, and `stop_reason` holds the value from the underlying summarization call in place of `"compaction"`.

The status code therefore can't tell you whether you have a summary. Test for `stop_reason: "compaction"` and for the block before you drop any messages from your history. When both are absent, read `stop_reason` to learn why the summarization call ended, for example `max_tokens` when it was cut off.